**Q: I pasted my server URL while adding a custom connector in Claude, and a sign-in option was already picked with "Detected" next to it. Should I change it?**

Usually not. A custom connector is a remote Model Context Protocol (MCP) server that you add to Claude by its URL. When Claude can read that server's settings, it selects them for you and marks the sign-in choice **Detected**. Keep any option carrying that label unless the server's own documentation says otherwise. The advice is the same whether you're adding the connector to your own account on a Free, Pro, Max, or Ultra plan or adding it for a Team or Enterprise organization. You still enter any credentials that the server needs before clicking **Add**.